A contractor has two weeks to scope a desktop video app for a tutoring company, and she wants one document on how a native video calling library fits into a windowed program. Anthropic's knowledge-work-plugins repository on GitHub has one. Its partner-built Zoom plugin, a Claude plugin for planning, building and debugging Zoom integrations, includes a use-case guide titled "SDK Wrappers and GUI Integration." The file is at `skills/general/use-cases/sdk-wrappers-gui.md` inside `partner-built/zoom-plugin`.

The guide's subject is building custom language wrappers and GUI applications with the Zoom Meeting and Video SDKs. It opens with a table of platforms and integration approaches, covering Windows .NET apps, Linux desktop apps and headless Linux bots. It then works through a Windows wrapper for C#, with an architecture, a project layout and example code. She can start from the row that matches her client's platform.